To avoid typos, the maintainer of a PHP car-insurance quote bot never wrote speaker names as text and used enum cases everywhere. On the PHP SDK for Claude API version `2026-10-21`, some of those spots now crash while others only show up in the PHPStan report.

The crashes come from `withRole()`. It accepts just the string now, and PHP throws a `TypeError` when it receives a `Role` case. Where the intent is to give a message a different role, build the class for that role:

```php
AssistantMessageParam::with('Here is your quote.');
```

The PHPStan reports come from messages written as arrays. An array whose `'role'` is a `Role` case keeps working at runtime, but PHPStan flags it. Replace the case with the string:

```php
['role' => 'user', 'content' => 'Hello, Claude']
```

Array messages still need their `'role'` key.